**OpenTelemetry methods in the Anthropic Rust SDK**

These Anthropic Rust SDK methods configure OpenTelemetry tracing:

| Method | What it sets |
| --- | --- |
| `Traces::content_mode()` | Whether spans include prompts and responses |
| `Traces::max_content_bytes()` | The content limit of each span |
| `.conversation_id()` | An ID linking calls into one conversation; it is exported in both content modes, so no secrets or personal data |
| `OpenTelemetry::tracer_provider()` | The tracer provider that gets the spans |
| `OpenTelemetry::propagation()` | Whether trace context and baggage headers are sent |
| `.open_telemetry(false)` | Spans off for one client |